**Shell startup files running before Claude Code's first Bash permission prompt**

Your shell startup files can run earlier than you might expect in Claude Code: during the time Claude composes the session's first Bash command, ahead of the permission prompt for it. This is a head start, and Windows has a related early start for PowerShell. One environment variable disables the head start and, on Windows, the PowerShell early start as well: `CLAUDE_CODE_DISABLE_SHELL_HEAD_START` with the value `1`, supported from Claude Code v2.1.327.

```powershell
$env:CLAUDE_CODE_DISABLE_SHELL_HEAD_START = "1"
claude
```